**Reference: fix skills in the UI5 Modernization plugin**

The UI5 Modernization plugin, a toolkit for modernizing SAPUI5 and OpenUI5 applications, includes 19 specialized fix skills. Each skill targets a specific category of UI5 linter rules. All of them rely on the UI5 linter twice, for detection and for verification.

The plugin's marketplace listing groups several skills by category. The table shows those groupings; it is not the whole set of 19.

| Category | Skills |
|---|---|
| Global namespace elimination | `/fix-js-globals`, `/fix-xml-globals` |
| Deprecated control replacement | `/fix-deprecated-controls` |
| Module dependency resolution | `/fix-cyclic-deps`, `/fix-pseudo-modules` |
| Manifest and component modernization | `/fix-manifest-json`, `/fix-component-async` |
| CSP compliance | `/fix-csp-compliance` |
| Bootstrap parameter updates | `/fix-bootstrap-params` |

Three of these categories are listed with a pair of skills. Removing global namespace use is shared between `/fix-js-globals` and `/fix-xml-globals`. Resolving module dependencies falls to `/fix-cyclic-deps` together with `/fix-pseudo-modules`. Modernizing the manifest and component is the work of `/fix-manifest-json` and `/fix-component-async`.

The other three categories are listed with one skill each. Deprecated controls are replaced by `/fix-deprecated-controls`, CSP compliance is handled by `/fix-csp-compliance`, and bootstrap parameters are updated by `/fix-bootstrap-params`.